**Effort levels or extended thinking disabled on a pinned model**

Features like effort levels and extended thinking can remain off in Claude Code after you pin a model ID that the installed Claude Code version doesn't recognize. This applies when Claude Code reaches Google Cloud's Agent Platform through an LLM gateway, the organization-run proxy between Claude Code and the model provider. The remedy is to declare the model's supported features yourself. For the Opus pin, use `ANTHROPIC_DEFAULT_OPUS_MODEL_SUPPORTED_CAPABILITIES`; Sonnet and Haiku have counterpart variables.